The ML-DSA-65 key is one of Anthropic's published signing keys for the Access Transparency transparency log, which is in beta. Checkpoints, the signed statements that commit to the log's entries, also carry this key's hash when they are signed from February 5, 2027. When the `axt-verify` verifier reports a checkpoint signature failure, the ML-DSA-65 hash never explains that failure unless your `axt-verify` release has the ML-DSA-65 key built in.